**TestDino MCP server: access, runs and debugging**

The TestDino MCP server, which connects AI coding agents to a team's TestDino test data, covers three areas for automated tests. For connection and access, it validates access and discovers organizations and projects. For test run analysis, it lists runs and reviews failures by branch, commit, author, environment and time range. For test case debugging, it inspects a case's details, historical failures, retries and artifacts.